Website Redesign & Landing Page Design is a plugin listed in the Claude marketplace on claude.com. As its name says, it handles two kinds of work: redesigning an existing website and designing a landing page. The starting point in both cases is a link. The user gives Claude the address of a page, and the plugin works from that page.